**`inspection-to-capa` is Chain 2**

The `inspection-to-capa` skill is Chain 2 of Anthropic's Claude for Manufacturing plugin. It has two member skills. `ncr-writeup` is loaded from `../ncr-writeup/SKILL.md` for steps 2 and 3, which write the nonconformance and search history. `root-cause-capa` is loaded from `../root-cause-capa/SKILL.md` for steps 4 to 7, which cover the timeline, the candidate causes, the 8D (eight-discipline) draft and the customer pack.